Dollars per month and requests per period answer different questions about Claude API usage. When the question is how much an organization's API usage may cost in one month at most, the relevant control is the spend limit. When the question is how many API requests the organization may send within a defined span of time, such as 60 in a minute, the relevant control is the rate limit.